Gareth manages IT for a regional theater and keeps handwritten notes on how each agent's tools were set up, including the permission setting. The notes have drifted, and he wants to read the current values directly.

The List Agents endpoint (`GET /v1/agents`) in the Claude API's Managed Agents beta returns a `tools` array for each agent. In Anthropic's example response, that array contains a toolset of type `agent_toolset_20260401`, with a `configs` array and a `default_config` object:

```json
"tools": [
  {
    "configs": [],
    "default_config": {
      "enabled": true,
      "permission_policy": {
        "type": "always_ask"
      }
    },
    "type": "agent_toolset_20260401"
  }
]
```

Inside `default_config`, `enabled` is a boolean and `permission_policy` is an object whose value sits under `type`, here `always_ask`. The `configs` array is empty in this example. Gareth finds the toolset entry by its `type` and records `default_config.enabled` and `default_config.permission_policy.type` for every agent.